What should a craft brewery's only programmer try first on Claude Fable 5? The habit from earlier models says to start small, perhaps renaming columns in the keg inventory report. Meanwhile, a production planner that juggles tank capacity, fermentation times, and seasonal orders has sat untouched for a year because it seemed too hard to delegate.

The planner is the better opening task. The recommended start with Claude Fable 5 is the top of one's difficulty range: a task harder than what would go to prior models. Testing Claude Fable 5 only on simpler workloads tends to undersell its capability range, although it handles straightforward tasks reliably too.

The programmer describes the planning problem and asks Claude Fable 5 to do three things: scope the work, ask clarifying questions, and then carry the task out.